The Claude API message `Access restricted by network policy. Contact IT Administrator.` accompanies a 403 sent to code in a `limited` cloud sandbox of Claude Managed Agents (beta, header `managed-agents-2026-04-01`). It covers the remaining restricted calls that fail with 403, meaning those without vault-specific or memory-specific wording. Despite its mention of network policy, editing the hosts that the environment allows does not clear it, because the API itself issues the error. Move the affected call out of the sandbox, and do not turn on `unrestricted` networking.